Grant applications arrive at a small arts foundation as PDFs, and a reviewer dashboard should show a short digest of each. The Java developer has prepared the PDF as an object and written a one-line instruction, but the project has only ever used `.addUserMessage("...")` with plain text. How do the file and the instruction travel together?

On the Claude API a user message can be a list of content blocks. In the Claude Java SDK, wrap the `DocumentBlockParam` in `ContentBlockParam.ofDocument()`, wrap the instruction in `ContentBlockParam.ofText()`, and pass the list to `.addUserMessageOfContentBlockParams(...)`.

```java
DocumentBlockParam doc = DocumentBlockParam.builder()
    .source(Base64PdfSource.builder().data(base64String).build())
    .build();

MessageCreateParams params = MessageCreateParams.builder()
    .model("claude-opus-5-6")
    .maxTokens(16000L)
    .addUserMessageOfContentBlockParams(List.of(
        ContentBlockParam.ofDocument(doc),
        ContentBlockParam.ofText(TextBlockParam.builder().text("Summarize this").build())))
    .build();
```

`DocumentBlockParam`, `ContentBlockParam` and `TextBlockParam` come from `com.anthropic.models.messages`.